An engineering lead at a recruiting platform is asked to approve a new version of a Claude-powered job-description writer. The evidence is a long chat log in which numbers appear, get revised and scroll away. She asks for something she can audit.

The `/claude-api hillclimb` workflow requires exactly that. Its flow directory, `.claude/hillclimb/<flow>/`, must be enough to verify every number behind a recommendation with no chat history, using `report.html`, `narrative.md` and the per-variant `vN/` files.

Where a metric lives depends on its shape. One that is computed per row belongs on the result rows, in the status table and in the report. One that is computed across cases, such as consistency between repeated runs, goes into `metrics.md` as a table comparing the variants, which the full report viewer renders. A prose description of that comparison is not a substitute for the table.